"5-hour limit reached - resets [time]" and "You've reached your weekly limit. It resets [day] at [time]." are Claude's limit-reached errors. They appear when a user hits a plan usage limit and does not have usage credits enabled. Usage credits are the pay-as-you-go option on paid plans that lets work continue past a limit. Each error states the reset time, which tells the user when Claude can be used again.